Two shell scripts at a logistics startup launch the same route-report agent on Claude Platform. One passes the agent as a short string, the other as an object, and a new engineer assumes that one of them is a bug. Both are valid. In Claude Managed Agents (beta `managed-agents-2026-04-01`), a session is a run of an existing agent, and the `agent` field on `POST /v1/sessions` accepts two shapes for naming it.

The first is the plain ID string:

```json
"agent": "agent_abc123"
```

The second is an object, which has room for a version number:

```json
"agent": { "type": "agent", "id": "agent_abc123", "version": 1 }
```

The script that needs to state a version uses the object, since the string carries only the ID. Either way, the ID comes from an earlier `POST /v1/agents` call.